A build job for a comic-book cataloging app inherits dozens of variables from a shared pipeline template. An engineer adds an admin token to the job, yet the Ruby step that registers the company's Google Cloud bucket seems to authenticate with a different credential.

The template is the place to look. The step calls the Admin API to set up customer-owned storage, the Enterprise Frontier Safeguards (EFS) beta feature that keeps Sealed Safety Data in your own bucket, and those calls require an access token with the `org:admin` scope. If `ANTHROPIC_API_KEY` and `ANTHROPIC_AUTH_TOKEN` are both set, the Anthropic SDKs send the API key, and so does the `ant` CLI. An inherited key wins even though the token is present.

Clearing it before the Ruby step lets the token go out:

```bash
unset ANTHROPIC_API_KEY
```